**Custom data retention and Claude for Word**

*Our organization set a custom data retention period for Claude. I assume the Word add-in follows it automatically?*

It does not. Claude for Word, the add-in that brings Claude into Microsoft Word, does not inherit custom data retention settings that your organization might have set. What applies to the add-in is its own stated handling: inputs and outputs are deleted on the backend within 30 days of receipt or generation, except in the cases outlined in Anthropic's privacy article "How long do you store my organization's data?", and data is cached for a number of hours after deletion. Admins should plan around that schedule rather than the custom setting.